**Holding an Atlas key: what to check in each language**

Holding a model API key from MongoDB Atlas, a developer who wants text converted into embedding vectors should check one thing per client library. In Python, that thing is the version number: anything below 0.3.7 of the `voyageai` package is too old for an Atlas key. In TypeScript, it is a configuration value: `https://ai.mongodb.com/v1` goes into the official client's `environment` option. A third path skips both libraries and sends HTTP requests straight to the Atlas Embedding and Reranking API. All three routes lead to models from Voyage AI, the outside embeddings provider that Claude Platform's guide describes.